The pre-build plan for a legal summarization application on Claude consists of three steps. First, decide whether Claude, Anthropic's large language model, suits the task, using indicators such as high document volume or a need for precise citations. Second, determine which details the summary should extract. Third, establish success criteria, meaning the standards by which the resulting summaries will be assessed. All three come before any building.